The data-visualization skill in Anthropic's Data Analyst plugin (anthropics/knowledge-work-plugins) opens its Python patterns with a setup block. It imports matplotlib.pyplot, matplotlib.ticker, seaborn, pandas and numpy, applies the `seaborn-v0_8-whitegrid` style, and then updates matplotlib's default settings in `plt.rcParams` for figure size, resolution and font sizes.

```python
import matplotlib.pyplot as plt
import matplotlib.ticker as mticker
import seaborn as sns
import pandas as pd
import numpy as np

plt.style.use('seaborn-v0_8-whitegrid')
plt.rcParams.update({
    'figure.figsize': (10, 6),
    'figure.dpi': 150,
    'font.size': 11,
    'axes.titlesize': 14,
    'axes.titleweight': 'bold',
    'axes.labelsize': 11,
    'xtick.labelsize': 10,
    'ytick.labelsize': 10,
    'legend.fontsize': 10,
    'figure.titlesize': 16,
})
```